**`/law-student:outline-builder [subject]`**

`/law-student:outline-builder [subject]` builds or extends a course outline in the student's own format, as part of the Law Student Plugin in Anthropic's claude-for-legal repository. It scaffolds a topic tree, sub-topic slots and case placeholders, then asks Socratic questions while the student fills in the rules from their own notes and casebook. It won't generate a populated outline from a syllabus alone.

```
/law-student:outline-builder [subject]
```